**How to assemble a growth-pulse page with sound numbers**

These steps follow the instructions that the growth-pulse skill, in Anthropic's Small Business plugin, gives Claude for its five-view growth report.

1. **Use the four reference files.** `reference/data_sources.md` maps connectors to metrics, with fallbacks. `reference/thresholds.md` holds the status cutoffs for each of the five views. `reference/output_template.md` sets the exact output structure. `reference/gotchas.md` lists the failure modes that produce confidently wrong growth advice.
2. **Choose one revenue source and name it.** A Shopify order settled in Stripe is a single sale, so counting it from both systems doubles it.
3. **Filter total rows before ranking customers.** The sales-by-customer summary returns a parent summary row and a separate total row for the same customer. Remove rows marked as totals before ranking customers or computing concentration. Otherwise the customer is listed twice and the concentration figure comes out too high.
4. **Total the QuickBooks rows.** Expenses and margin are not to be read from the QuickBooks P&L summary. Add up the rows, as covered by Trap 2 in `../../shared/quickbooks-report-traps.md`.
5. **Lay out the default page.** The default deliverable is an HTML page in the house style with one panel per view. Show revenue trend, cost per lead and win rate as stat tiles whose context line is the comparison. Put campaign return and product performance in tables with tabular-nums spend and revenue columns.
6. **Mark status and finish with actions.** Give each view a status pill of good, warn or critical, or n/a in plain text. End with the three actions, ranked, in their own panel. The same page serves the "Best for skill" preference, since five views compare best side by side on one screen.